At a tutoring company, Rachel wants copies of a new project area's conversations, along with anything Anthropic's safety systems find in them, delivered to storage her team can read. An earlier area created with default settings produced no copies at all.

That result matches the default. In the Claude API's Create Workspace endpoint (`POST /v1/organizations/workspaces`, beta organization API), `inference_data_privacy.transcripts_storage` sets where copies of the Workspace's transcripts and its cases go. Cases are Anthropic's safety findings about those transcripts. The default, `internal`, means no External Storage, so no copies are made. With `external`, they go to the External Storage named by `external_storage_id` once the attach takes effect.

```json
{
  "name": "Tutor Chat",
  "inference_data_privacy": {
    "transcripts_storage": {"type": "external", "external_storage_id": "estrg_..."}
  }
}
```

Rachel includes `efs-2026-10-01` in `anthropic-beta` and uses her user API key.